One check keeps failing while a junior engineer fixes how text messages appear on screen, and she would rather rerun just that check after each edit than wait for everything else.

In the test suite of the Browser Use Demo, part of Anthropic's claude-quickstarts repository, pytest can be pointed at a narrower target. A path selects a single file:

```bash
pytest tests/test_message_renderer.py -v
```

To go narrower, she adds pytest's `::` separator after the file name, followed by a test class, and optionally a second `::` followed by a method:

```bash
pytest tests/test_message_renderer.py::TestMessageRenderer -v
pytest tests/test_message_renderer.py::TestRenderMethod::test_render_string_message -v
```

The first line runs the `TestMessageRenderer` class. The second runs only `test_render_string_message` inside the `TestRenderMethod` class, which suits her case of repeating one test while she edits.